To fake a typing effect, a cover-letter tool waits for Claude's complete reply and then prints it one character at a time with short pauses. Job seekers sit through the real wait and then the artificial one.

Streaming in the Anthropic Python SDK removes the need for the trick, because the text can be printed as Claude generates it. Open `client.messages.stream()`, the recommended streaming helper, in a `with` block and loop over `stream.text_stream`, which yields the response text in pieces:

```python
with client.messages.stream(
    model="claude-opus-5-6",
    max_tokens=64000,
    messages=[{"role": "user", "content": "Write a cover letter for a baker's role"}]
) as stream:
    for text in stream.text_stream:
        print(text, end="", flush=True)
```

In the `print` call, `end=""` stops Python from adding a line break after every piece, and `flush=True` pushes each piece to the screen immediately. The example calls Claude Opus 5.6 with `max_tokens` set to 64000.